A solo maintainer has already written down which parts of her project are trusted and which kinds of bugs matter. Now she wants something that splits the code into pieces and reviews them in parallel, without wiring it up herself.

The `vuln-scan` skill is built for this step. It comes from the repo accompanying Anthropic's May 27, 2026 guide "Using LLMs to secure source code," which describes working with Claude Opus, and it supports discovery, the stage where models look for vulnerabilities.

The skill reads `THREAT_MODEL.md`, the file kept with the code that records what counts as a vulnerability; the repo's threat-model skill produces that file. It then partitions the target into focus areas and fans out parallel review agents per area, in line with Anthropic's advice to divide the search so agents don't converge on the same shallow bugs. Its output is structured findings that the next steps consume directly.